**Some of our customers use our chat product, and others are companies paying us for raw Claude API access. Will Anthropic work out which is which on their user profiles?**

You state it yourself through `access_type`, a field on the user profile, the record that represents one end customer. Customers who use your product are `application`, which is the default and gets set when the field is left out. A company that buys API access from you, such as through your gateway, is `passthrough`. Omitting the field for that company would give it `application`, so `passthrough` has to be sent explicitly. With the Python SDK:

```python
client = anthropic.Anthropic()

profile = client.user_profiles.create(
    access_type="passthrough",
    external_user_details={"reference_id": "cust-8f2a1c", "country": "US"},
)
```

For a chat product customer, drop the `access_type` line.